Indexing help-center articles for a Claude support assistant involves embedding calls at two moments: when articles are stored and when a user asks something. With Voyage AI, each call should declare which kind of text it carries, because a prompt matching that kind is added in front before embedding, and this can improve the vectors and the retrieval results. The declaration is `input_type`: `"document"` at indexing time and `"query"` at search time. Leaving it out or setting it to `None` is wrong for retrieval. A search-time HTTP request looks like this:

```bash
curl https://ai.mongodb.com/v1/embeddings \
  -H "Content-Type: application/json" \
  -H "Authorization: Bearer $VOYAGE_API_KEY" \
  -d '{
    "input": ["How do I reset my password?"],
    "model": "voyage-4",
    "input_type": "query"
  }'
```